Lena, who runs engineering at a small software shop, keeps a log of messages from Anthropic to her organization. A teammate's ticket mentions one of them by its identifier, and she wants to pull up that message alone. In the Claude Platform's beta Compliance API these messages are review notices, and the Get Review Notice endpoint reads one review notice:

```
GET /v1/compliance/review/notices/{notice_id}
```

She replaces `{notice_id}` with the identifier from the ticket. The companion endpoint, List Review Notices at `GET /v1/compliance/review/notices`, returns Anthropic's notices to the organizations her key can reach, newest first by default, and includes a notice only if the key can read every case in its `case_ids`. For a single known notice, Get Review Notice is the direct call.